**`alert()`, `prompt()`, `print()` and `confirm()` in embedded sites**

These four browser functions don't work normally in a website embedded in an MCP App, that is, a site loaded in an `<iframe>` inside the app's view in Claude. `alert()`, `prompt()` and `print()` have no effect, and `confirm()` returns `false`. Build dialogs into the page itself. File links are limited too: a link to a file doesn't download the file. The embedded site inherits the sandbox of the view that surrounds it.